**Financial misconduct and executive misconduct checklists compared**

The internal-investigation skill of the employment-legal plugin, in Anthropic's claude-for-legal GitHub repository, supplies four templates for a sources checklist, the list of evidence an investigation should gather. The HR, financial misconduct and executive misconduct templates have 11 items each, and the whistleblower template has 10. All four use one item shape: an `id`, a `source` description, a `status` that begins as `open`, and `notes`.

The two misconduct lists differ in where they look.

| Area | Financial misconduct | Executive misconduct |
|---|---|---|
| Spending | Subject's expense reports; records of who approved expenses or transactions | Expense reports and approval records |
| Distinctive records | Vendor/contractor contracts, invoices and payment records; AP (accounts payable) and GL (general ledger) entries; system access audit logs | Board and compensation committee resolutions, minutes and approvals; employment agreement and amendments; equity grants, exercises and vesting |
| Outside interests | No dedicated item | Conflict of interest disclosures, or their absence; outside business activity records |
| Email/messaging | Subject, approvers, counterparties | Subject, relevant counterparties |
| Interviews | Subject; approvers; counterparties or vendors if accessible | Subject; direct reports, peers and board members as witnesses |
| History | Prior audits or reviews covering the period | Prior complaints or concerns raised about the subject |

Item 11 is identical in both templates:

```yaml
  - id: 11
    source: "Upjohn warning documentation"
    status: open
    notes: ""
```

The HR and whistleblower templates also close with Upjohn warning documentation. The HR version explains what the item asks for: confirming that interviews were preceded by Upjohn warnings and that this was documented.